Twelve technical skills for working with Google Search Console are packaged together in one Claude marketplace plugin on claude.com. According to its listing, the set spans property mapping, authorized read queries, pagination, data freshness, filters, alignment with GA4 (Google Analytics 4), bulk export and quality assurance (QA) of reports. Anyone looking to add these skills to Claude will find them under the name GSC (Search Console) Optimizer - Automations.app.